Personal connectors in a Claude Tag group DM work the same way as personal connectors in a Slack channel. These are the connectors on your own claude.ai account, distinct from the connections an admin set for the workspace and the organization. Claude can use them in a group DM under two conditions: the task is one that you asked for, and you have allowed the use. Outside those conditions, Claude Tag works in the group DM with its own service accounts.